"Run Cowork in the cloud," the toggle for cloud sessions of Claude Cowork, is off by default on Enterprise plans. Enabling it takes two steps: an owner turns the toggle on in Organization settings > Cowork, then grants the Cowork in the cloud capability to a group with custom roles. With the HIPAA configuration applied to Claude Code (local mode) and Cowork (local mode), Cowork in the cloud isn't available, and no setting turns it on.